# What Claude Desktop on 3P is and what it runs on

Claude Desktop on third-party (3P) is the standard Claude Desktop application paired with a managed configuration that turns on third-party inference mode. A rollout has four stages: check the devices, choose how the configuration will be delivered, install the app, and verify the deployment. An administrator who wants to try it first can set up a single machine.

The device check matters because of tasks. In a task, Claude works with files and tools on the user's device, and Claude Desktop runs a virtual machine on that device for this work. To run tasks with all their tools, a device needs one of these platforms:

- **macOS** 14 (Sonoma) or later, on Apple silicon or Intel (x64), installed from a `.dmg` or `.pkg`.
- **Windows** 10 build 19041 (version 2004) or later, Windows 11 included, on x64 or Arm64, installed from an `.msix`.
- **Linux (beta)**: Ubuntu 22.04 or later, or Debian 12 or later, on x64 or Arm64, installed from a `.deb`.

All three platforms share the same memory figures: 8 GB minimum and 16 GB recommended. The virtual machine takes up to 4 GB while it runs, so on a device with 8 GB or less it can start, but tasks can run slowly.

Hardware virtualization must be working, and Windows also needs the Virtual Machine Platform optional feature. The readiness check, a small standalone program that needs no installation or sign-in, verifies both, together with the macOS and Windows requirements. On Linux it verifies the CPU architecture and the extra packages and device access that the virtual machine needs, but it does not check the distribution or its version.